Which platforms let an agent write and start a program that runs many other agents? There are three: Claude Platform on AWS, Claude Models on Google Cloud (Anthropic managed), and the Claude API itself. Availability does not differ among them. Each provides the capability in beta, for all models, by way of the Managed Agents API. In Claude Managed Agents the capability is called dynamic workflows, and the programs that the agent writes are called workflows.